An operations lead, Hannah, wants a quick view of which quote requests are paused and why, without opening every file.

Anthropic's claude-for-manufacturing plugin keeps that list on its private Open work page. The intake form contract gives each open inquiry one pipe-separated line in the `## Open inquiries` block:

```
- EH-RFQ-0912 | Example Hydraulics | file: inquiries/example-hydraulics-EH-RFQ-0912.intake.txt | paused_at_step: 5 | waiting_on: customer answers to Q1-Q3 | stale_after: 2026-11-17 | bid_decision_state: draft
```

The order is fixed: RFQ reference, customer, the file on the page, `paused_at_step` (the step of the RFQ-to-quote chain where it waits), `waiting_on`, `stale_after` as an ISO date, and `bid_decision_state` (whether an estimator has ruled). The line carries that last field so a stale check never resurfaces a declined inquiry. On quote, decline or withdrawal, the line moves to `## Closed` with the date.